Two customers who each hold their own bucket can't share a single workspace for it. A business serving both with Claude sends each one's traffic through a workspace linked to that customer alone, with that customer's bucket attached along with any key they hold. This one-customer link is how the customer's own bucket works in Enterprise Frontier Safeguards (EFS).